**Q: I'm new to running our Claude for Government tenant, and we have several organizations under it. How do I make one Compliance API key that covers all of them?**

Create it in the tenant admin portal, which only tenant administrators can open. The steps are:

1. Go to **Settings > Admin API keys**.
2. Under **This key can read**, select **Compliance activity feed**.
3. Enter a name for the key.
4. Click **Create key**.
5. Copy the key before you click **Done**, since it is shown only once.

Your portal may show **Settings > Compliance API keys** instead. In that case, a new key created there needs only a name. The resulting key lets the Compliance API, Claude for Government's read-only audit event feed, return events for every organization in the tenant.